Filings, transcripts, broker notes, expert calls, data rooms and a firm's own research history all have to be read by someone at an investment firm. In the front-office arrangement that Anthropic describes, Claude reads across this coverage universe first, with analysts and deal teams working alongside it. This "first reader" role for research and diligence appears in Anthropic's guide "The AI investment firm."